**Q: What do I need to gather to nominate someone as an MCP Member?**

The Member nomination checklist in SEP-2148, "MCP Contributor Ladder" (created 2026-01-15, status Final, recorded as accepted), needs GitHub handles, contribution links, a duration in months, and sponsor attestations. The Model Context Protocol project requires 2 or more different organizations among the sponsors.

```
**Nominee:** [GitHub handle]
**Sponsors:** [GitHub handles]
  - **Organizations represented:** [Must be 2+ different orgs among sponsors]

**Contributions:**
- [ ] Link to merged PR(s)
- [ ] Link to issues filed/triaged
- [ ] Link to discussions participated in
- [ ] Duration of participation: [X months]

**Sponsor Attestations:**
Sponsors confirm
- [ ] Sponsors confirm nominee demonstrates community values
- [ ] Sponsors confirm nominee demonstrates sustained engagement
```

Sponsors must attest to both points, community values and sustained engagement.